# Which key limits which extension in Claude Desktop on 3P?

Skills and plugins reach Claude Desktop on 3P (third-party mode) by several routes, and each managed-configuration key covers only its own.

| Route | Key | Since version |
| - | - | - |
| Skills that users create or upload, or that Claude saves | `skillCreationEnabled` | 1.25927.0 |
| Claude Code's bundled skills and workflows | `disableBundledSkills` | 1.15962.0 |
| Plugin marketplaces that users add | `userPluginMarketplacesEnabled` | 1.37937.0 |

All three are booleans.

Choose `skillCreationEnabled` to control authoring in the app. Skill files added outside the app are not blocked by it, existing skills on the device remain usable, and neither organization plugins nor bundled skills change.

Choose `disableBundledSkills` when WebFetch/WebSearch aren't available. It disables deep-research and similar bundled items.

Choose `userPluginMarketplacesEnabled` to control marketplaces. When it is off, the app hides any marketplace the organization did not add and normally does not load its plugins. Off normally stops more than that: plugins in skills folders, along with their hooks and servers, and /plugin-authoring. The change is reversible, because turning the key on again restores those marketplaces.

The marketplace key has gaps to close elsewhere. Claude Code in a terminal is not limited by it. Claude Code managed settings usually win over it unless they carry `parentSettingsBehavior: merge`, so marketplaces need restricting there too. It also holds only while the app runs in third-party mode, and a user who chooses Claude.ai at sign-in can leave that mode. The `deploymentMode` key is the way to prevent that.